A Python program that mixes client sessions with standalone calls in the Claude Agent SDK does not need two different stream-reading loops. One helper that accepts an async iterator of messages is enough, and its loop ends by itself once a `ResultMessage` has arrived. The parameter can be typed like this:

```python
from collections.abc import AsyncIterator
from claude_agent_sdk import Message

async def collect(stream: AsyncIterator[Message]) -> str:
    async for msg in stream:
        ...
```

Sharing works because `AsyncIterator[Message]` is what both `ClaudeSDKClient.receive_response()` and `query()` return.